**Keeping members signed in: up to 10 test users**

Members of your Claude Console organization can lose the ability to sign in with Claude when you open your OAuth app to outsiders before Anthropic approves it, because only test users can sign in until approval. To preserve sign-in for as many as 10 members, make them test users within the same save. This behavior belongs to opening an app to other people in the Sign in with Claude beta.